**Updating the thinking configuration**

"Update thinking configuration" is a step in migrating Claude API code from earlier model generations. For Claude 4.6 and later models it has two parts. First, replace extended thinking with adaptive thinking. Second, use effort as the control for how deeply Claude thinks. Skipping the step has a concrete cost on Claude 4.7 and later models, which return a 400 error when a request still contains the `budget_tokens` parameter.